**We just got the machine running again. What happens if I tell Claude's breakdown-diagnosis skill to close out the ticket for me?**

You get the note, and you apply it yourself. The breakdown-diagnosis skill in Anthropic's Claude for Manufacturing plugin tells Claude to say that it never writes to a system of record, and also to say so when no connector to your maintenance system (CMMS) is live. Claude is then to produce the close-out note itself as a labelled draft covering what was found, what was done and what to watch, in the words a technician would put in the close-out field. It must never offer to close the ticket later. The skill also rejects telling you to paste a note without supplying one, because that hands the work back.